Some Kubernetes network plugins begin enforcing a policy a little after a pod has started. A Claude Code self-hosted runner behind the self-hosted Agent Proxy (public beta) should therefore wait until outside addresses no longer connect and the proxy responds on port 8443. The loop below counts consecutive passes, resets to zero on any failure, and finishes at three. A wait longer than 60 seconds ends in failure, which keeps the runner from starting. Add it to the pod template as the init container `wait-for-egress-rule`:

```yaml
spec:
  initContainers:
    - name: wait-for-egress-rule
      image: <your-registry>/claude-runner:latest
      command:
        - timeout
        - "60"
        - bash
        - -c
        - |
          connects() { timeout 2 bash -c 'exec 3<>"/dev/tcp/$0/$1"' "$1" "$2" 2>/dev/null; }
          passes=0
          until [ "$passes" -ge 3 ]; do
            if ! connects "${KUBERNETES_SERVICE_HOST:?}" "${KUBERNETES_SERVICE_PORT:?}" &&
              ! connects 1.1.1.1 443 && ! connects 169.254.169.254 80 &&
              connects <proxy-host> 8443
            then passes=$((passes + 1)); else passes=0; fi
            sleep 1
          done
      securityContext:
        allowPrivilegeEscalation: false
        capabilities:
          drop: ["ALL"]
```